If the account that starts Anthropic's orchestration mode example can overwrite or delete a file, a shell command requested by `claude-opus-5-6` or by one of its parallel subagents can do the same. The example, written with the Python SDK for the Claude API, executes bash tool calls on the local machine with no sandbox, under the permissions of the launching process. The function responsible is `run_bash`, and its own docstring labels it "No sandbox: example code only."